**`--aws-sigv4` in the Delete a Vault curl call**

The `--aws-sigv4` option is how the curl call for the beta Delete a Vault endpoint authenticates on Claude Platform on AWS. It signs the request with AWS SigV4, and no Anthropic API key is sent. Three arguments work together:

```bash
--aws-sigv4 "aws:amz:$AWS_REGION:aws-external-anthropic" \
--user "$AWS_ACCESS_KEY_ID:$AWS_SECRET_ACCESS_KEY" \
-H "x-amz-security-token: $AWS_SESSION_TOKEN"
```

The first includes the region and `aws-external-anthropic`, the second supplies the AWS access key ID and secret access key, and the third passes the AWS session token.